**We enabled our federation rule for a second Claude workspace and the token exchange broke. History says `workspace_id_required`. Wasn't the workspace picked automatically?**

Only while the rule had a single enabled workspace. In Workload Identity Federation, a rule enabled for all workspaces or for more than one needs the request to name a workspace. Omitting `workspace_id` then yields `401` `authentication_error`, logged in the Claude Console's authentication history as `workspace_id_required`.

Supply the `wrkspc_...` ID that the token should be scoped to, using the method that fits your client:

- Anthropic SDK: set the `ANTHROPIC_WORKSPACE_ID` environment variable.
- Raw request to `POST /v1/oauth/token`: add the `workspace_id` body field.
- `ant` CLI: put `workspace_id` in a federation profile and set `ANTHROPIC_PROFILE` to that profile's name.